A developer who wants to know what a grader found lacking in an agent's work can read it from the Managed Agents session object in the beta Claude API. After an intermediate `needs_revision` verdict, the grader's text describes what's missing; after `failed`, it gives the reason recovery is not possible; after `satisfied`, it accounts for the criteria being met. The text comes from the most recent evaluation, and the value can be null. It is stored in the `explanation` field of the outcome's entry in `outcome_evaluations`.